**Briefing: the NetSuite SuiteCloud plugin on the Claude marketplace**

NetSuite SuiteCloud is a plugin listed on the Claude marketplace at claude.com/marketplace/plugins/netsuite-suitecloud. Its one-line summary reads: "Develop NetSuite SuiteCloud solutions with SuiteScript, SDF, and best practices." The listing also says that the plugin is compatible with Claude.

**What it contains.** The plugin is described through its skills, the parts of the plugin that support key areas of SuiteCloud development. Eight areas are named in the listing:

1. SuiteScript
2. SDF
3. UIF SPAs
4. Security
5. Permissions
6. Documentation
7. Modernization
8. SAFE Guide best practices

These eight are introduced with the words "such as", so they are examples of the areas that the skills support and are not presented as a complete inventory. SuiteScript and SDF appear both in this list and in the one-line summary. Best practices appear in both places as well, and the list ties them to the SAFE Guide.

**Who it serves.** Two audiences are named: SuiteCloud developers and SuiteApp teams. According to the marketplace listing, the plugin helps them create code and project artifacts that are "accurate, secure, and maintainable". That wording covers two kinds of output, code and project artifacts, and applies the same three qualities to both. The claim about those qualities is the listing's own description of the plugin.